# Worked Example: Investigating a Failed Pipeline with the Data Engineering Plugin

Suppose an engineer finds that an overnight Apache Airflow pipeline did not finish. The engineer has the Data Engineering plugin from the Claude plugin marketplace, which takes questions and commands in natural language. Each quoted prompt below is one of the examples in the plugin's listing.

**Start with the failure.** The engineer asks, "Why did my ETL pipeline fail last night?" Diagnosing failures is one of the jobs of `af`, the plugin's integrated command-line tool for interacting with Airflow instances from the terminal. The tool also lists DAGs (Airflow's pipeline definitions), manages connections and triggers runs.

**Follow the data.** Lineage shows where a table's data comes from (upstream) and what depends on it (downstream), and the plugin traces either direction across pipelines. To see what feeds one table, the engineer writes, "Trace the upstream lineage of the orders table".

**Inspect a table.** The plugin can profile tables and check data freshness, meaning how current the data is. One prompt asks for both: "Profile the customers table and check freshness".

**Rerun and query.** After a fix, the engineer can use `af` to trigger a run. The warehouse can then be queried in natural language to answer a business question, such as "How many active users signed up last month?"

As this kind of analysis proceeds, the plugin caches the patterns it discovers and its mappings from tables to concepts. According to the marketplace listing, that cache makes repeated analysis faster over time.